**Approved for Claude nonprofit pricing. Discount link does nothing, and the Team plan option is greyed out. Fixes?**

Treat these as two separate problems.

For the discount link, apply nonprofit pricing once you're approved, while signed in with the email address used for verification. If that doesn't work, clear your browser cache and try again in an incognito window, or contact Anthropic support.

For the greyed-out Team plan option, make sure you're signed in to the correct Claude account and that you have admin permissions. Since both problems can come down to which account you're using, confirm the signed-in email first.